A software vendor sells a contract drafting product and routes its customers' Claude traffic through one Anthropic organization. It offers Enterprise Frontier Safeguards to those customers. An engineer assumes that adding an encryption key will start the log of Anthropic staff views across the entire organization at once.

The log in question is Access Transparency, which records human views of covered content by Anthropic personnel. For an organization that offers Enterprise Frontier Safeguards to its customers and carries their traffic, attaching a customer-managed encryption key (CMEK) doesn't turn it on organization-wide. It turns on for one workspace at a time.

The scope is decided by the first case that fits, and this case comes first. It takes precedence over both the Claude Platform case and the Claude Enterprise case, so the engineer shouldn't apply the Claude Enterprise whole-organization rule to this organization.